A developer building an IT helpdesk assistant has a lookup tool that points Claude to other tools. She adds a friendly line, "Found 2 matches", next to the pointers in the tool's answer, and the next request is rejected.

On the Claude Messages API, those pointers are `tool_reference` blocks, and a tool result can't carry text, an image, or a document beside them. The request fails with a 400 `invalid_request_error` containing `cannot be mixed with other content`. She fixes it by deleting the text block, so that `content` holds the `tool_reference` blocks alone.

A different message appears when async tools are involved. If the result is a running result (`status: "running"`) or a late result (one sent after an async call's first result), the API returns ``a `tool_result` that holds a `tool_reference` block`` instead.